Where you find the request ID of a Claude API call depends on which kind of object your Python code is holding. With a raw response from the Anthropic Python SDK, the kind that exposes headers, look up the `request-id` header through `raw.headers.get("request-id")`. With an ordinary message, no header lookup is necessary, because the SDK has already filled a public property from that same header: `_request_id`.

```python
# Raw response
raw = client.messages.with_raw_response.create(...)
request_id = raw.headers.get("request-id")

# Ordinary response
message = client.messages.create(...)
request_id = message._request_id
```